**Which classic scope covers deleting a Zoom Docs file**

Deleting a file in Zoom Docs is listed separately from editing one. The write scope `docs:write:admin` covers creating files and modifying their metadata, and the "Delete a file" API is absent from its list. According to `classic-scopes.md`, the OAuth reference bundled with the Zoom plugin for Claude, deletion has dedicated scopes in a plain and an admin form: `docs:delete` and `docs:delete:admin`. Neither one is associated with any other API.